**Google Cloud Storage as the target of an EFS move**

Google Cloud Storage can be the destination when you leave an Amazon S3 bucket in Enterprise Frontier Safeguards (EFS, beta), but the standard steps for changing a bucket cover only a move to a new S3 bucket. For a move from S3 to a Cloud Storage bucket, talk to your Anthropic account team. The reason is that Anthropic places a limit on the number of buckets for customer-owned storage on Claude Platform.